One morning, none of Arjun's Claude Code preferences seemed to apply. He had edited `settings.json` the evening before to add a hook, a script that runs at a named event, and he had misspelled the event's name. That single typo took every other setting in the file down with it.

Claude Code 2.1.101 (April 10, 2026) improved settings resilience for exactly this case. An unrecognized hook event name in `settings.json` no longer caused the entire file to be ignored.

Arjun checked his installed version with `claude --version`, found that it was older than 2.1.101, and updated. From then on, the same kind of mistake did not cost him the whole file. The event name was still unrecognized, so he also went back and corrected its spelling.